**Q: I remember Anthropic's Advolve story quoting a 90% drop in working time and a 15% bump in ad returns. Have I got those numbers right?**

Yes, both figures match. Anthropic's case study on Advolve, an AI-native company that automates digital marketing, reports that with Claude the company reduced operational work time by 90%. It also reports a 15% increase in customer return on ad spend, usually shortened to ROAS. The 15% figure refers to the returns of Advolve's customers on their advertising. These are the two headline results of the case study, which lists them alongside Advolve's ability to manage millions of ads simultaneously with Claude as the orchestrator of its platform.